# From saved pictures to a renovation plan with Claude

People who plan a renovation often collect dozens of photos they love without being able to name what the photos have in common. Claude can look across those saved inspiration images and identify the specific design style they share. A named style helps in two ways: it makes matching pieces easier to find, and it gives the homeowner words for explaining the vision to contractors. Once the style is known, Claude can search across price ranges and point out where saving makes sense and where spending more is worth it.

Claude Academy describes this workflow as "Turn inspiration into design plans," a personal use case rated at 15 minutes. Its goal is a personalized, cost-effective renovation plan with a balanced investment strategy.

The request to Claude has a few parts. Ask it to identify the style in the images, to explain what defines that style, and to find materials that can actually be bought. Then ask for a spreadsheet arranged by material category, so that cost, quality, and investment value can be compared side by side.

The result is an editable spreadsheet that gathers the research in one place: style definitions, material options per category, price comparisons, and direct links. In the Academy's kitchen example, Claude labeled the style Modern Organic, meaning clean minimalism with warm natural materials, and built a workbook of four sheets:

1. Style Guide
2. Material Database
3. Three Complete Packages
4. Investment Strategy & ROI

The homeowner can use the file to make decisions and change it as the plan develops.